# Design Note: One Compaction Pattern, Automatic or Manual

Context compaction swaps a long conversation history for a summary so that work with Claude can continue in fewer tokens. A Claude Cookbook tutorial from November 24, 2025 applies the pattern to two kinds of Python application, which differ in what makes the history grow and in who does the compacting.

**Tool-using agents.** Tool use drives the token growth here. In the Anthropic Python SDK, `tool_runner` with `compaction_control` enabled handles the cycle. On detecting that usage is above the threshold, it holds off the next API call and injects a user message asking Claude to summarize progress. The summary comes back in `<summary></summary>` tags, which are not parsed and serve to guide the model. The runner then discards the entire history, including all tool results, keeps just the summary, and resumes.

**User-driven chat without tools.** The growth comes from the exchange itself: questions, detailed answers, follow-ups and further answers. Left alone, the history is resent in full each time, so by turn 50 every API call contains all 50 exchanges. The application's own loop takes over the runner's job. It tracks token usage after each turn, asks for a summary once the threshold is exceeded, puts that summary in place of the history, and carries on with the compressed context.

**Consequence for the design.** After a compaction in either case, the summary is the only record of earlier turns in the context.

**Scope.** For Opus 4.6, server-side compaction is recommended over the SDK-based form.